Sofia starts a long database migration on a remote server in the afternoon and has to leave for her son's soccer practice. Her current habit is to carry the laptop along and tether it just to check progress.

Remote Control lets her continue the work from a phone or a browser. Her task runs in an SSH session, in which Claude Desktop drives Claude Code on the server. She first checks the Remote Control requirements. Next she sends the session's first message in Desktop, and then she connects the session to Remote Control. No Claude Code sign-in on the server is needed for this, because Desktop signs the session in with her Claude account. For a long or overnight task, she keeps Desktop running, signed in, and connected to the server, so the laptop stays on at her desk.